**Claude pushed a branch from my cloud session and it's almost right. Do I need a new session to fix it and open the PR?**

No, stay in the conversation you already have. Once a Claude Code cloud session pushes its branch to GitHub, you can look through the diff, add inline comments, create a pull request, or send another message so Claude continues working. Creating the PR and making further edits both take place within that one conversation. You also don't have to wait for the push to get involved: while Claude is still working, you can watch and steer it, or you can step away and return when it's done.